The Models API in the Anthropic C# SDK has a listing call and a lookup call. `client.Models.List()` is awaited and returns a page of Claude models; `Paginate()` on that page is consumed with `await foreach`, and each item exposes an `ID`. `client.Models.Retrieve` takes a known model ID, such as `claude-opus-5-6`, and fetches that model alone.

```csharp
var page = await client.Models.List();
await foreach (var m in page.Paginate()) { Console.WriteLine(m.ID); }
var one = await client.Models.Retrieve("claude-opus-5-6");
```